**Q: Where does sample size go in the anthropics/healthcare clinical trial protocol template, and what else is in the stats part?**

Sample size belongs in 9.2. Section 9, Statistical Considerations, of `FDA-Clinical-Protocol-Template.md`, the template bundled with Anthropic's clinical-trial-protocol skill, is made up of four subsections:

- 9.1 Statistical Hypotheses
- 9.2 Sample Size Determination
- 9.3 Populations for Analyses
- 9.4 Statistical Analyses

Subsection 9.4 is divided further. It begins with 9.4.1 General Approach and 9.4.2 Analysis of the Primary Efficacy Endpoint(s), then continues with headings for secondary endpoints, safety analyses, baseline descriptive statistics, planned interim analyses, sub-group analyses, tabulation of individual participant data and exploratory analyses. The skill's README warns that generated protocols do not substitute for professional biostatistician review.